**Before I add the Cafeteria connector to Claude, I'd like to know what it can change. Can it edit or delete the research data?**

It cannot alter the data, because the data tools of the Cafeteria connector for Claude are read-only. That covers ranking the most-mentioned names, analyzing named brands or topics, and running SQL against Cafeteria's tables. The connector has exactly one write action, and it is a notification: it tells the Cafeteria team about a custom table you asked for. A custom research table is something the connector can offer when Cafeteria's existing data doesn't cover your question, and that request is sent only if you ask for it.